**So my MCP server samples with a weather tool, the model asked for Paris and London, and I only had Paris ready. I sent that one back and carried on. Fine, right?**

That sequence is invalid. Suppose the assistant message holds two `get_weather` tool uses, `call_abc123` for Paris and `call_def456` for London. If the next user message has a result only for `call_abc123`, an assistant text response after it is invalid because not all tool uses were resolved. The valid order puts both results, `toolUseId: "call_abc123"` and `toolUseId: "call_def456"`, in that single user message, and the assistant's comparison of the two cities comes afterward.

Model Context Protocol sampling (server-requested LLM generation through the client) is deprecated as of protocol version `2026-07-28`; existing implementations SHOULD migrate to direct LLM provider APIs, and new ones SHOULD NOT adopt it.